**Claude Code sessions and the consumer training opt-out**

A developer who uses Claude Code through a consumer account, such as one on the Free, Pro or Max plan, may ask whether opting out of model training reaches coding work or only conversations. It reaches both. Coding sessions are covered alongside chats by the same control, the "Help Improve Claude" toggle under Settings > Privacy. Safety-flagged conversations remain an exception to the opt-out, and commercial products like Claude for Work and the Anthropic API are addressed separately by Anthropic.